**Q: I'm new to hookify and would love a worked example. How would I get flagged when an API key is hardcoded in a TypeScript file?**

The README of hookify, Anthropic's plugin for creating hooks from markdown rule files, has a rule for this called `api-key-in-typescript`:

```markdown
---
name: api-key-in-typescript
enabled: true
event: file
conditions:
  - field: file_path
    operator: regex_match
    pattern: \.tsx?$
  - field: new_text
    operator: regex_match
    pattern: (API_KEY|SECRET|TOKEN)\s*=\s*["']
---

🔐 **Hardcoded credential in TypeScript!**

Use environment variables instead of hardcoded values.
```

It uses `event: file` and two `regex_match` conditions. The first limits the rule to paths ending in `.ts` or `.tsx`. The second looks in the newly added text for `API_KEY`, `SECRET` or `TOKEN` followed by an equals sign and a quote. When both match, the message advises using environment variables instead.